**Hey all, I inherited our company's Agent Skills last month. Whenever one misbehaves I burn an hour working out what it's for, whom to ping and what's live. How do other admins handle this?**

Keep an internal registry with an entry for every Skill. Three of its fields answer exactly your questions:

- **Purpose:** the workflow that the Skill supports.
- **Owner:** the team or individual responsible for maintaining it.
- **Version:** the version that is currently deployed.

An entry might read: purpose, sales pipeline reporting; owner, the sales operations team; version, whichever one production is pinned to. A complete entry also records the Skill's dependencies and its evaluation status. Make documenting the Skill part of your deploy step, so that purpose, owner and version are written down when it is uploaded through the Claude Skills API.